An integration developer at a logistics firm maintains an in-house HTTP client that only forwards headers it has been told about. She is adding a call that removes finished bulk jobs from the Claude API and needs to know which Anthropic-specific headers to let through.

The call is the Delete a Message Batch endpoint, `DELETE /v1/messages/batches/{message_batch_id}`. In the beta API reference it accepts three headers, all marked optional:

- `anthropic-version`, a string, for example `2026-10-21`
- `anthropic-beta`, an array of AnthropicBeta values
- `anthropic-workspace-id`, a string

She adds all three to the client's list. Authentication is separate from them: a request to `api.anthropic.com` also carries `Authorization: Bearer $ANTHROPIC_API_KEY`. Whatever headers are set, the Message Batch must have finished processing, and one that is in progress must be canceled first.